A two-person startup wants a prototype bot that joins Zoom calls, turns speech into text and passes it to an AI model. Their backend engineer, Hana, prefers structured configuration files, a command-line tool and containers that start together, and she is looking for an official example close to that setup.

The Zoom plugin's `meeting-sdk/linux` skill points to Zoom's official Headless Sample for the Meeting SDK on Linux, in the GitHub repository zoom/meetingsdk-headless-linux-sample. The skill describes it as modern and TOML-based, with a CLI and Docker Compose. It demonstrates AssemblyAI integration, Anthropic AI and production-ready config management.

The other official sample, the Raw Recording Sample, takes a traditional C++ approach with config.txt. Hana's preferences match the Headless Sample, available at https://github.com/zoom/meetingsdk-headless-linux-sample.